With `limits.max_live_subagent_threads`, an operator of a self-hosted Claude Managed Agents server decides how many subagent threads a session may hold simultaneously. The default is `25`, the accepted range is `1` to `4000`, and the variable is `CMA_LIMITS__MAX_LIVE_SUBAGENT_THREADS`. When a session reaches the limit, its agent can't start another subagent. A thread stops counting only after it is archived or terminated, so idle ones are included. Agents started by dynamic workflow runs are left out of the count.